# How to give a scheduled job a key for the Claude Tag API

A scheduled job can manage Claude Tag, the Slack teammate version of Claude, through the Claude Tag API. The API is a beta for Claude Enterprise organizations and authenticates with an Enterprise Admin API key.

1. **Decide what the job does.** The API changes how Claude behaves in a channel or workspace, audits the settings that apply and the origin of each, and grants tool access through Claude Tag Bundles (named sets of access to your tools).
2. **Request matching scopes.** Ask your primary owner to create the key with `read:claude_tag`. Add `write:claude_tag` if the job makes changes.
3. **Supply the key through the environment.** Set `ANTHROPIC_API_KEY` where the job runs. Never put the key in source control, and don't pass it around to colleagues.
4. **Test it.** This Python SDK code contains no key text, and the SDK adds the `experimental-claude-tag-2026-10-21` beta header:

```python
import anthropic

client = anthropic.Anthropic()

workspaces = client.beta.organization.claude_tag.slack_workspaces.list()

for workspace in workspaces:
    print(f"{workspace.id}: {workspace.slack.workspace_id}")
```

5. **Note who owns the key.** The organization owns it, not the individual who made it. When that person departs, the key stays valid and the job carries on.

Step 5 is a reason for step 3. A copy left in a commit or a chat message isn't disabled by its creator's departure, so anyone holding that copy still has a working key.